**From edited values to a `kubectl apply` or Kustomize deploy of a tunnel**

Edits to `values.yaml` reach a Claude Enterprise MCP tunnel installed with `kubectl apply` or Kustomize by way of a rendering step. Standing in the directory that holds `values.yaml`, render the chart at the verified version and digest, deploy the output, and then watch the rollout. The rendering command is `helm template`:

```bash
helm template mcp-tunnel \
  oci://us-docker.pkg.dev/anthropic-public-registry/charts/tunnel:<chart-version>@<chart-digest> \
  -n mcp-tunnel \
  -f values.yaml > rendered.yaml
kubectl apply -f rendered.yaml
```

Kustomize can take the place of the last line, and `mcp-tunnel` stands for the install's name.